**Q: If a skill from an MCP server says "run scripts/setup.sh", can the agent just run it?**

Only after the user explicitly approves that skill. The "no implicit local execution" rule in SEP-2640, the MCP Skills Extension (created 2026-04-23, Final), says MCP-served skill content MUST NOT cause code to run on the host without explicit per-skill user approval. It covers two routes. The first is declarative fields the host parses, such as hooks and frontmatter scripts, which hosts MUST either ignore or put behind approval. The second is instructions in the skill body telling the model to call a host code-execution tool. Hosts MUST apply the same approval gate to such calls while the model acts on an MCP-served skill, whether it runs a bundled script or an arbitrary command.